**Q: I'm new to this. What decides whether my agent touches test data or live systems, and is that the same thing that runs the agent?**

Those are two separate components in the production-ready stack described in Anthropic's article "Don't let infrastructure slow down your agent build."

The MCP gateway does the routing. An agent reaches systems through MCP servers, and the gateway gives it one governed way to do so. It also decides whether a call goes to a frozen copy of real data, used for evals, or to production.

The agent runtime does the running. It runs the agent at scale, the same way in evals and in production.